Where can Claude run code in a sandbox at stable status? Besides the Claude API, the options are Microsoft Foundry (hosted on Anthropic), Claude Models on Google Cloud (Anthropic managed) and Claude Platform on AWS. A team working with `claude-mythos-preview`, the Claude Mythos Preview model, should plan around two of those four, Microsoft Foundry and the Claude API. The feature in question is the code execution tool.